**Q: My teardown script for Claude Managed Agents sends `user.interrupt`, then blocks until every dynamic workflow run reports that it ended. It hangs. What am I missing?**

The script is waiting for something the interrupt never causes. In Managed Agents (beta, `managed-agents-2026-04-01`), `user.interrupt` stops the agent's turn and ends no workflow run. No event your client sends ends a run either.

The agent stops its runs when you ask it to, so send a `user.message` such as:

```text
Stop all of your workflow runs.
```

After that, wait for each run's `workflow_run.status_ended`. A run stopped this way ends with `result.type: "stopped"`. The message returns 400 while the session is `idle` with `budget_reached`, until you raise or remove the budget. It also returns 400 while the session is `idle` with `requires_action` (usually accepted with async tools), so answer waiting tool calls first.